**Worked example: a debugging day on Claude Models on Google Cloud (Anthropic managed)**

Dana uses Claude Code in the terminal with Claude Models on Google Cloud (Anthropic managed) and wants fast mode, which trades a higher per-token price for quicker responses.

She starts with eligibility. This provider offers fast mode for Opus 5.5 and later and for Fable 5.2, on Claude Code v2.1.352 or later. Opus 5.6 would need v2.1.354 or later. She stays in the terminal because fast mode isn't available in the Code tab of Claude Desktop on this provider.

Her session opened on a model with no fast mode here, so when she runs `/fast`, Claude Code switches her to Opus 5.5. Tomorrow's session will need `/fast` again, since it is run per session.

Later the terminal prints `Using standard speed on Opus 5.5 · fast mode wasn't available`. The session has fallen back to standard speed, and she types `/fast on` to try again.

In the afternoon a different line appears: `Fast mode paused: your cloud provider refused a fast request · trying again in 30m`. A fast mode request failed with a 403 or 404 error. She can wait, or run `/fast on` to retry sooner. Google Cloud's Agent Platform shows the same two messages, and the paused one requires v2.1.323 or later there.

For a one-off non-interactive prompt, she names a supported model in `--model` and passes fast mode in `--settings`:

```bash
claude -p "Summarize this project" --model claude-opus-5-5 --settings '{"fastMode": true}'
```